A data engineer named Tomás left a long migration running in Claude Code on his office workstation. He also has a cloud session working on documentation. From his laptop he wants to pass a schema decision to both without retyping it.

Cross-session messaging in Claude Code, where Claude writes a piece of text to another of his sessions, reaches both, and in both cases the message passes through Anthropic servers. For the workstation, it arrives over that machine's Remote Control connection. For the cloud session, it goes from Anthropic servers straight to the session.

Starting a conversation with a session on another of his machines requires Claude Code v2.1.225 or later. Cloud sessions and Remote Control sessions on other machines show up in `/list-agents` while his laptop session is connected to Remote Control, so he connects it and then asks Claude to send the decision.